**`disabledBuiltinTools` changes in Claude Desktop v2.37337.1 (3P)**

`disabledBuiltinTools` was updated twice for third-party (3P) deployments in Claude Desktop v2.37337.1 (2026-10-13). First, an entry spelled with underscores or hyphens, such as `web_fetch`, began producing a configuration warning that gave the correct name, `WebFetch`. Second, a `WebFetch` or bare `Bash` entry added by device management started applying to Cowork and Chat conversations that were already open.